The `gke` line in `cma-values.yaml` tells the sandboxes chart of self-hosted Claude Managed Agents which DNS setup a GKE cluster uses. Add it in two cases. For Cloud DNS for GKE, which Autopilot clusters use, write `gke: {dns: cloudDns}`. For NodeLocal DNSCache, write `gke: {dns: nodeLocalCache, kubeDnsUpstreamIP: <address>}` and fill in the address that this command prints:

```bash
kubectl -n kube-system get svc kube-dns-upstream -o jsonpath='{.spec.clusterIP}'
```